Every organization's Access Transparency transparency log (beta) has a fixed origin string, `axt.anthropic.com/<your organization UUID>`, and Anthropic's verifier refuses signed checkpoints that carry any other origin line. The UUID behind that comparison must not come from the Compliance API responses being checked. The Claude Console supplies it, for child organizations too: either through the parent's list of organizations, or on `platform.claude.com/settings/organization` after switching to the child. That value goes into the `--org` flag of `axt-verify`.